**Q: How does the TRES recon gaps skill add dollar values and on-chain balances to the gaps it found? Any type gotchas?**

The tres-recon-gaps skill in the TRES Finance plugin for Claude Code takes all the IDs from the reconciliation results, after any asset filter, and passes them to the TRES Finance `assetBalance` query with currency `"usd"` and limit 200. Shown with shortened result fields:

```graphql
query GetAssetBalancesWithFiat($ids: [String], $limit: Int, $currency: String) {
  assetBalance(id_In: $ids, limit: $limit, currency: $currency, excludeUnderDelegation: true) {
    totalCount
    results { id calculatedBalance historicalBalance }
  }
}
```

```json
{"currency": "usd", "ids": ["<id1>", "<id2>", ...], "limit": 200}
```

The skill flags one type detail as important: `id_In` expects `[String]`, not `[ID]`, which is why `$ids` is declared as `[String]`.